Does the company's AWS organization keep outside accounts away from its resources? If it does so with resource control policies, known as RCPs, one request should go out early in the project: an exception that covers Anthropic's AWS account. The request applies when the customer-owned bucket will be on Amazon S3, and it is part of preparing for the Enterprise Frontier Safeguards (EFS) beta on Claude Platform.